The sole in-house lawyer at a brewery keeps forgetting to pull up the renewal list, and she fears learning too late that a mark has slipped past its due date. The ip-legal plugin in Anthropic's claude-for-legal repository includes an agent for this, called `ip-renewal-watcher`.

The agent runs the plugin's portfolio skill on a schedule, weekly by default, and posts the Mode 2 report, which is the deadline report grouped by urgency, to the channel named under Renewal alerts in the plugin's CLAUDE.md file. Urgent items get different treatment. If any 🔴 items appear, meaning deadlines in a grace period or assets that have lapsed, the agent posts them immediately regardless of the schedule. The deadlines in the report are computed from the register, so she should still verify each one against the registry before filing or paying.